**Passing a storage failure back to Claude**

Claude learns the outcome of a file operation from the result your application returns, so a failed operation has to be reported there. Suppose Claude sends a `delete` for `/memories/notes.txt` and no such file exists. The reply carries the explanation as text together with a failure flag:

```json
{
  "type": "tool_result",
  "tool_use_id": "toolu_01C4D5E6F7G8H9I0J1K2L3M4",
  "content": "Error: The path /memories/notes.txt does not exist",
  "is_error": true
}
```

The message goes in `content`, and the flag for memory tool errors is `"is_error": true`.